**How did Anything generate code before it switched to Claude?**

With a lot of workarounds, according to Anthropic's case study. The models Anything depended on were prone to outages. Its team built multi-stage code generation pipelines that called separate agents to produce code, which was then spliced in manually. They also relied on RAG (retrieval-augmented generation) pipelines to find the relevant code and package documentation. This left little room to focus on the product itself. Single-page applications were achievable with that setup, but a production-quality product with databases, integrations and mobile deployment was a different problem entirely.